**Deciding whether a Claude Code purge failure needs hand deletion**

To tell whether leftover Claude Code data must be deleted by hand, check which version printed the `Couldn't delete` list. A version earlier than v2.1.339 means yes, and what counts is the version in use at the time of the failure. Next, check where each listed path lives: the manual step covers only listed paths within `~/.claude/projects/`, `~/.claude/tasks/`, `~/.claude/debug/`, or `~/.claude/file-history/`, not those directories in full. This rule is part of finishing a failed `claude purge`, alongside handling each listed item and rerunning the command.